**Catching a tool call that was cut off mid-input**

Parsing success says little about whether Claude finished writing a tool's arguments. When input streams unbuffered under `eager_input_streaming` on the Claude API, a half-written input generally turns into a valid-looking partial object. A response that ended at `max_tokens`, for example, may hold a `write_file` call with only part of its `contents`. What exposes the problem is the reason the response ended: the client executes tools solely when `stop_reason` equals `"tool_use"`.